Does the application send thinking blocks back on a Claude model with preserved thinking? Does it also keep recent turns verbatim, or run its summary request in the background? A yes to both questions means that the developer must attend to how preserved thinking interacts with compaction on demand, the Claude API's beta feature for requesting a summary of older turns. A no to either question means that the interaction can be ignored.